**Should I compact early to save money?**

*My rule has always been to summarize the context as soon as possible, since long histories are expensive. Does that still hold for Claude Fable 5.1?*

Test it before keeping that rule. On Claude Fable 5.1, tokens read from the prompt cache cost $0.25 USD per million, which is 2.5 percent of that model's input price. That figure is specific to Claude Fable 5.1; cache-read pricing differs by model on the Claude API.

Given that rate, compaction (condensing a long conversation into something shorter) done early for savings can strike the wrong balance between cost and intelligence. Try triggering it at later points in your sessions and compare both what you pay and how good the results are.